The owner of a bike shop, Gus, knows his "best" product depends on who is counting. One item brings in the most money, another earns more per sale, and a third sells fastest. He wants a promotion plan that ranks things his way.

The content-strategy skill in Anthropic's Small Business plugin settles this before any analysis. Claude asks him, "How do you want me to measure 'top performers'?" The choices are total revenue, profit margin, sales velocity (how fast items are selling), or a combination. His pick becomes the metric for ranking his top performers.

Claude then asks, "Do you have seasonality patterns in mind?" If Gus has noticed patterns, Claude says "Tell me about them" and captures them. If he has none, Claude tells him, "I'll use industry benchmarks for your category."